A developer reading through a set of finance workflow commands keeps meeting two kinds of names: some look like functions, and others begin with two tildes. He wonders which kind a command uses to point at a tool.

In the LSEG Financial Analytics Plugin from Anthropic's anthropics/financial-services repository, commands reference the MCP tools of the LFA MCP Server by their exact tool name, for example `bond_price` or `interest_rate_curve`. The tilde names are placeholders for categories, which organize the tools for clarity. There are 11 of them:

- `~~bond-pricing`
- `~~fx-pricing`
- `~~ir-curves`
- `~~credit-curves`
- `~~fx-curves`
- `~~options`
- `~~swaps`
- `~~volatility`
- `~~qa`
- `~~time-series`
- `~~yieldbook`

So `~~bond-pricing` labels the group holding `bond_price` and `bond_future_price`, while a command that prices a bond names `bond_price` itself.